**Will Claude Code accept this path as a working directory?**

A mapped drive letter or a `\\wsl$` path isn't treated as a network location by Claude Code. A local-looking path is refused, though, if a symbolic link or junction takes it to a network location, and so is a UNC share like `\\server\share`. An automount path like `/net/<host>` is refused too, except when Claude Code was launched from a directory under that host's automount, and even then reads there go through the network path check. Claude Code v2.1.257 and later classes the refused forms as network paths.